**Trying another geography without editing the agent**

To compare how an agent pinned to `"us"` runs under `"global"`, or under the workspace default, a developer using Claude Managed Agents does not have to update the agent. A single session can be given its own setting, with two limits: it must be chosen when the session is created, as it stays fixed afterward, and the workspace's `allowed_inference_geos` must permit it. The tool is a per-session `model` override. `{"id": "claude-opus-5-6", "inference_geo": "global"}` changes the pin, while `{"id": "claude-opus-5-6"}`, with no `inference_geo`, clears it.